Two weeks lost to a second round of questions, defensive pricing, and responses that cannot be compared: these are the costs that one Claude for Manufacturing skill attributes to a vague request for quote. Its remedy is to spend most of its effort on a complete package for suppliers. If completeness is out of reach, it names every missing item along with the place it should have come from. The skill holding that bid quality follows package quality is `supplier-quote-request`.